An energy co-op analyses meter readings with a Claude agent, and its Java service wants the readings in place from the moment a new run begins. The readings were uploaded earlier (`file`), and the agent and environment already exist, as a session requires an existing agent.

Claude Managed Agents (beta) handles this with session resources. In the Anthropic Java SDK, `addResource` on `SessionCreateParams` mounts the uploaded file as part of creating the session:

```java
import com.anthropic.models.beta.sessions.BetaManagedAgentsFileResourceParams;

var session = client.beta().sessions().create(SessionCreateParams.builder()
    .agent(agent.id())
    .environmentId(environment.id())
    .asyncTools(BetaManagedAgentsSessionAsyncToolsEnabledParams.builder().build())
    .addResource(BetaManagedAgentsFileResourceParams.builder()
        .fileId(file.id())
        .mountPath("/data.csv")
        .build())
    .build());
```

One call names the stored agent, the environment and the file. The resource builder identifies the upload by `file.id()` and mounts the readings at `/data.csv`.